# Troubleshooting: "Your organization requires approval for this tool" in Claude Code

**Symptom.** Each time Claude calls a particular claude.ai connector tool, Claude Code stops and shows `Your organization requires approval for this tool`, although you wrote an allow rule for it or chose a looser permission mode.

**Cause.** Your organization set that tool to `ask`. Organizations can give each tool on a claude.ai connector a control of `ask` or `blocked`; Claude Code loads these at startup and enforces them locally, other than in the Claude desktop app's local and SSH sessions.

**Confirm it.** In a session where Claude Code fetches connectors itself (terminal, VS Code, JetBrains or Agent SDK), run `/mcp` and check the setting listed for the tool.

**What won't remove the prompt.**

- Switching to `acceptEdits`, `auto` or `bypassPermissions` mode.
- Adding a matching allow rule.
- Saving your answer, which the terminal doesn't offer for these tools.

**Variant: the call is denied with no prompt.** In `dontAsk` mode, or in a `-p` run where nothing can answer, Claude Code denies the call. Use a session where you can approve it.

**Variant: a cloud scheduled task didn't use the tool.** Such a task can run without an `ask` tool instead of waiting for approval.

**Variant: a teammate isn't prompted on every call.** They may be in a local or SSH session of the desktop app. The app withholds `blocked` tools before delivering a connector, but the `ask` setting doesn't get through to Claude Code there. Those tools fall under the session's ordinary permission rules.